# Before and after: trimming the skill list of a spreadsheet agent

A developer building on Claude Managed Agents (beta) defined an agent whose only job is to work on Excel workbooks. Skills, the reusable filesystem-based resources that carry a domain's workflows, context and best practices, are attached when the agent is created. Each entry in the `skills` array gives a `type`, a `skill_id` and, optionally, a `version`. The lists below are written for the Python SDK and passed as the `skills` argument of `client.beta.agents.create`.

**Before**

```python
skills = [
    {"type": "anthropic", "skill_id": "pptx"},
    {"type": "anthropic", "skill_id": "xlsx"},
    {"type": "anthropic", "skill_id": "docx"},
    {"type": "anthropic", "skill_id": "pdf"},
]
```

**After**

```python
skills = [
    {"type": "anthropic", "skill_id": "xlsx"},
]
```

**Why the first list worked.** A session accepts up to 500 skills, counted as the deduplicated set across all agents in that session, so four entries are far below the ceiling. An agent also uses a skill automatically when it is relevant to the task, which holds for every kind of skill.

**Why the second list is better.** Each attached skill has a price whether or not the task calls for it. Its instructions and metadata take up a modest share of the session's context window, and mounting more skills lengthens the time the session's sandbox needs to start. This agent handles no presentations, Word files or PDFs, so three of the four entries added cost without serving its task.

**What stayed the same.** Neither list sets `version`, so the Excel skill resolves to `latest` in both. To hold the agent on one release, the developer would set `version` to a specific version, an option open to Anthropic and custom skills alike.